The `/analyze-swap-curve` command of the LSEG Financial Analytics Plugin presents four things: a swap curve table with government overlay, curve metrics, a real rate decomposition, and trade recommendations with DV01-neutral ratios. DV01 is sensitivity to a one basis point rate move. The output has a set order. It leads with a curve shape summary and the key metrics, 2s10s and the butterfly, and it follows with detailed tables and a trade idea section.